**When replies from Claude Opus 5.6 are hard to read**

A developer who finds Claude Opus 5.6's output difficult to follow should look at what the system prompt already says about style. The recommended fix is a deletion: take out old style instructions, for example one that asks the model to skip grammar so that replies stay brief. Readability improved in Anthropic's testing once such outdated style rules were gone, because Claude Opus 5.6 then produced more natural writing.